**Q: In a supervisor setup, how does the top agent actually call the other agents?**

It calls them as tools. Anthropic's "Building Effective AI Agents" guide explains that in a hierarchical system, also called a supervisory system, the individual subagents are treated as tools, and the supervisor agent uses a tool-calling model to decide which of those agent tools to invoke. Across a full request, the supervisor analyzes what came in, routes it to the appropriate role-specific specialists, and then synthesizes their responses. The guide compares this to an effective human team, where specialists focus on their domain and coordinators handle distributing the work and integrating the results.